**Decision guide: which part of "Cowork Workshop: Foundations" fits your situation**

Anthropic's Cowork team offers "Cowork Workshop: Foundations" on demand. Over one hands-on hour it introduces Cowork, a mode of Claude for delegating work. The session moves from setup to a finished deliverable, shows how Claude can be taught a team's way of working, and tours the tools Cowork uses to gather context. Its topics match these situations.

**If you have never given Cowork a task,** start with the first topic. It explains what Cowork is and how to hand over a first task, which according to the webinar means installing the desktop app, pointing Claude at a working folder, connecting your tools, and delegating one piece of work end-to-end.

**If your team has processes that Claude should follow,** look to the second topic. Global instructions, projects, skills, and plugins encode those processes so that Claude runs them as the team would.

**If your work happens in web apps or dashboards,** the third topic applies. For those, the webinar presents Claude in Chrome.

**If you want edits made inside Word, Excel, PowerPoint, or Outlook,** the third topic also applies. It covers Claude for M365, which provides in-document editing across those four applications and is shown as a way to use Cowork wherever work lives.